**Q: Workflow or agent? I'm building on the Claude API and can't decide.**

Ask yourself whether you already know the steps. A structured workflow is a sequence that you define yourself, and it is the right pick when you know exactly which steps complete the task. An agent is the better pick when you aren't sure what those steps should be. With an agent, you skip the fixed sequence, give Claude a goal and a set of tools, and let it work out how to combine them.

If you can write out the whole procedure in advance, build a workflow. If the procedure depends on what each request turns out to need, build an agent, and expect trade-offs in reliability and cost in return for that flexibility.